**The `onEngagementStatusChange` listener**

`onEngagementStatusChange` is the event whose listener cleans up state in the Contact Center web example of the Zoom plugin, a partner-built Claude plugin in anthropics/knowledge-work-plugins. The handler reads `engagementStatus.state` from the event. When that value equals `"end"` and `currentEngagementId` (the active engagement's ID) is set, it deletes that engagement's entry from the `stateByEngagement` map. The `render` call sits outside the condition, so every status change causes a re-render with the new state.

```javascript
zoomSdk.addEventListener("onEngagementStatusChange", (evt) => {
  const state = evt?.engagementStatus?.state;
  if (state === "end" && currentEngagementId) {
    stateByEngagement.delete(currentEngagementId);
  }
  render(currentEngagementId, state);
});
```